Claude Sonnet 5.6, Claude Sonnet 5.5 and Claude Sonnet 5 work with threshold compaction on Microsoft Foundry (hosted on Azure), Microsoft Foundry (hosted on Anthropic) and Claude Models on Google Cloud (Google managed). Claude Sonnet 4.6 has narrower coverage: it is listed on the Anthropic-hosted Foundry variant and the Google-managed offering, but not on the Azure-hosted variant. Threshold compaction is a Messages API beta that summarizes older context automatically at a token threshold.